**A colleague's `provider "anthropic"` block sets `workspace_id` with a key that has no workspace scope. Can I copy that for my `org:admin` profile?**

No. Your colleague is using the only exception to the rule. In the beta Terraform provider on the Claude API, a block that uses an organization-level credential, such as an `org:admin` login, can't set `workspace_id`.

The exception arrived in provider 0.2.0: an API key that isn't scoped to a workspace acts in the workspace that `workspace_id` names. It covers neither Admin API keys nor `org:admin` profiles. In all other cases the credential decides the workspace, `workspace_id` is optional, and the provider stops if the two disagree. For work inside a workspace, give a separate provider block a workspace credential.